**Two Console orgs under the same kind of Enterprise parent: one accepted the EFS terms, one didn't. Is Compliance API setup the same for both?**

No. Accepting the Enterprise Frontier Safeguards (EFS) and Enterprise Data Controls terms turns on the Claude Compliance API for an organization. A linked Claude Console organization that has accepted both therefore skips the standard setup steps.

The linked Console organization without EFS has nothing to turn on in Claude Console. It needs whoever manages the parent organization to enable the Compliance API, or it can contact its account team. When the API is enabled at the parent organization level, the enablement cascades to every linked organization, Claude Console ones included.